Logic that is specific to one application, such as a lookup in its own database, reaches Claude through a tool that the developer builds. The developer describes the tool with a schema, executes it when Claude calls it, and hands back what it produced. Calls like these account for the vast majority of tool-use traffic on the Claude API, and the tools behind them are called user-defined tools.